Priya writes grant applications with Claude in the Desktop app's Code tab, in light mode by day and dark mode at night. Her Claude Code mod, a plugin that changes the interface, gives her messages one fixed bubble color, which looks wrong in one mode or the other.

Per-mode message colors solve this. The theme that `makeColors` returns has `inputs.light` and `inputs.dark`, and each accepts four message colors:

- `bg-user-message` and `text-user-message` for the bubble and text of her own messages
- `bg-assistant-message` and `text-assistant-message` for the bubble and text of Claude's replies

Her mod also passes a `style` object to `$.theme.set`, so she has one cleanup step first. She removes `color` and `backgroundColor` from the matching `UserMessage` or `AssistantMessage` entry. Those two properties take precedence over message colors, and leaving them in would keep the fixed bubble in both modes.